**Q: We don't have a trademark search tool hooked up to the ip-legal plugin. I assume the clearance skill just drops the adjacent-family check in that case?**

No, it keeps the check visible. The `/ip-legal:clearance` skill in Anthropic's claude-for-legal repository tells Claude not to skip the sweep silently. With no connector, Claude says that none is available and lists the adjacent families (substitute words a competitor would consider when the direct mark is taken) as the explicit next-step input for a full professional search.

A connected trademark search tool changes the procedure. Claude then re-runs the search against each family you confirmed, covering exact matches, phonetic matches and, where relevant, translations of foreign equivalents. The results go into the Similar Marks table with the `Adjacent family` source noted.